Ultrareview, Claude Code's deeper cloud review started with `/code-review ultra`, can deliver its results to a pull request. When the review's target is a `github.com` pull request, you can have Claude post the finished findings to that PR as a comment. The comment comes from your own GitHub account. Posting requires Claude Code v2.1.227 or later, and the `--post` flag preselects the posting option in the launch dialog.